**I want Claude to build a report every morning, partly from a spreadsheet on my laptop. I assume it can grab the file whenever it runs?**

Only while the Claude desktop app is open. What you want is a scheduled task: a prompt you save that Claude runs hourly, daily, weekly, on weekdays or on demand. It suits daily reports, weekly digests and recurring data pulls. A scheduled task can use everything a regular task can, including connected tools, skills and installed plugins. Files on your computer are the conditional part, since the task reaches them only while the Claude desktop app is open. For your morning report, keep the desktop app open at the time the task runs.